A use of a copyrighted work might be authorized by the copyright owner, by the owner's agent, or by the law. Anyone telling Anthropic in writing that a Claude user is infringing their copyright must say that they believe, in good faith, that none of these three authorizes the disputed use. This declaration is the good-faith belief statement, one of the six items that Anthropic requires in a written claim.